The Chat SDK × Claude Managed Agents quickstart, Anthropic's browser research analyst in anthropics/claude-quickstarts, requires `@anthropic-ai/sdk` version 1.0 or later. That version floor exists because the project depends on `event_deltas` and `accumulateManagedAgentsEvent`. Having the right SDK does not by itself settle streaming: token previews are gated per organization while the 2026-07-01 update rolls out. The project's `skill.md` discusses this under the heading "Token previews are gated per org".